**Q: If a Claude for Manufacturing skill searches our SharePoint library for a PM plan and gets nothing back, it can just report that no plan exists, can't it?**

No. Under `shared/computed-figures.md` in Anthropic's Claude for Manufacturing plugin, a negative claim such as "has no history," "no plan exists" or "not in the file" must cite the exact query or filter that returned nothing. The file also warns that a search tool may be incomplete, noting that SharePoint search under-reports. In that case the skill is told either to enumerate the folder instead or to say "not found by search" rather than "does not exist." The file treats these as different claims. An empty result from a possibly incomplete search earns only "not found by search."